**`structured_output` can be missing**

`structured_output` is the field where Claude Code puts schema-conforming data when `claude -p` runs with `--output-format json` and `--json-schema`. It is not always present. If the run ends without valid structured output, for example because Claude declined the request, the response leaves the field out. A script should confirm that `structured_output` exists before it uses the value.